**When Claude reports a different email than the one you entered**

Two login failures in Claude involve emails that disagree. In the Claude Code CLI, authentication can fail with an email mismatch error. During SSO login, the callback can return an address other than the one typed in, producing the message "Check which account you're signed in to." If the organization is on an Enterprise plan or is a Console organization, uses Okta, and provisions seats with SCIM, either failure may come from SCIM and SSO sending different emails, known as an Okta SSO/SCIM email mismatch.